A Claude Tag Google connector added with Google sign-in has the same reach as the signed-in Google account: Claude can read whatever that account can see. Before testing the connector, the admin should share the relevant Drive folders and calendars with that account in Google. This step matters for the recommended dedicated account, such as `claude@yourcompany.example.com`, which has no access until content is shared with it.